What a user can see when Claude searches Consilio data is set by the entitlements that user already has on the Consilio web products. This scoping applies to every response, according to the Claude marketplace listing for Aurora, the read-only connector that gives Claude access to Consilio engagement, document and other data. As the listing describes it, asking through Claude does not widen a user's view beyond those existing entitlements.